**Q: What are the four Ds in Claude Academy's AI fluency material? A colleague told me one of them is "Debugging."**

Debugging isn't one of them. The 4D framework consists of:

1. Delegation
2. Description
3. Discernment
4. Diligence

Claude Academy teaches the framework in AI Fluency: Framework and foundations, where it serves as the way to learn to collaborate with AI effectively, efficiently, ethically, and safely. If you want to study the four parts, that title is in the "Build your AI fluency" part of the "Claude for personal use" collection.